Ayesha, a freelance C++ developer, wrote a bot that stays alive by sleeping in a loop. It starts without errors, yet her handler for joining the session never prints anything.

The Zoom Video SDK Linux session-join example in the partner-built Zoom plugin names this problem: callbacks such as `onSessionJoin` do not fire under a `while/sleep` loop, because that loop does not dispatch SDK events. According to the example, the SDK uses Qt/GLib internally for event dispatching, so a GLib main loop is required. Ayesha replaces her sleep loop with the example's version, where `glib_timeout_callback` checks whether the bot should stop:

```cpp
g_loop = g_main_loop_new(NULL, FALSE);
g_timeout_add(100, glib_timeout_callback, delegate);
g_main_loop_run(g_loop);  // Blocks here, SDK events dispatch on this thread
g_main_loop_unref(g_loop);
```